**Q: How can I tell whether caching is actually happening?**

Check the usage figures in the Claude API response. With prompt caching enabled, two fields tell the story.

On the first request, `cache_creation_input_tokens` reports how many tokens Claude wrote to the cache. On follow-up requests, `cache_read_input_tokens` reports tokens read back from the cache, and the number matches what was written earlier. Seeing the same count move from the creation field to the read field confirms that your cached content is being reused.

If you change the content, new cache creation tokens show up, because Claude writes the changed version to the cache. One more thing to know when a write never appears: a cache breakpoint whose content is under the minimum length writes nothing.